**Q: My calendar app already lists my meetings. What would Claude tell me about my schedule that I can't see there?**

With the Microsoft 365 connector, Claude searches your connected tools simultaneously, so it can judge your calendar against your email and documents. It can pick out meetings that need preparation or where you'll be making decisions, show where you're overbooked, find where you have real focus time, and flag scheduling problems you should fix now. It also shows how your schedule and your communications relate. As an example, Claude might point out that you present at a Wednesday board meeting, the 47-slide deck sent Friday is still unreviewed, and Tuesday has no prep time set aside.